**SSH remote session (Claude Desktop)**

An SSH remote session is a Code session in Claude Desktop that is split across two machines. The interface stays in Claude Desktop on the user's device, and the Claude Code engine runs on another machine that the user reaches over SSH. On that host, the engine edits files, runs commands and sends model requests to the inference endpoint. The host can be a development server, a build box or a cloud workstation, and the code on it doesn't have to be copied to the device. In Claude Desktop on third-party (3P), these sessions require version 1.40609.0 or later.